Background compaction (beta on Claude Platform) sets three rules for the period when its summary request is still running. Keep the conversation going on the full history and append each new turn. Leave every message already in the history unedited. Hold off on any further compaction request until the pending one has either been swapped in, meaning its summary has replaced the messages it covered, or has failed.